**What does the technical part of the marketing plugin's SEO audit actually look at?**

The `/seo-audit` skill in Anthropic's marketing plugin, published in the GitHub repository anthropics/knowledge-work-plugins, includes a technical SEO checklist. It has Claude evaluate the technical foundations that affect crawlability and rankings, and there are eight of them: page speed, mobile-friendliness, structured data, crawlability, broken links, HTTPS, Core Web Vitals signals, and indexation. This checklist is step 4 of the skill's process, coming after keyword research, the on-page audit and content gap analysis, and before the competitor comparison. A user who wants only this part can choose the "Technical SEO check" audit type.